After a switch to Claude Haiku 5.5, a parser that grabs the first content block may find no answer there. The response can open with a thinking block, even if the request never set `thinking`, and that block holds only a `signature` beside an empty `thinking` field. Selecting blocks by `type` repairs the parser. If the application also wants the summarized thinking it had on Claude Haiku 4.5, the Messages API request needs the `display` option:

```json
"thinking": { "type": "adaptive", "display": "summarized" }
```